# Code review: a Python parser for remote session transcripts

A pull request adds this Python function, which processes one decoded JSON page from the Compliance API's remote session messages endpoint (available to Claude Enterprise organizations). The request was sent with `limit=100`.

```python
import json

def process(body):
    messages = sorted(body["data"], key=lambda m: m["created_at"])
    calls = []
    for m in messages:
        for block in m["content"]:
            if block["type"] == "tool_use":
                calls.append(json.loads(block["input"]))
    done = len(messages) < 100
    return messages, calls, done
```

**The sort should go.** The times in `created_at` record when each message was committed. Two consecutive messages can share one value or invert slightly, so the order in `data` is the one to preserve.

**The `done` test is wrong.** A response that hits its size limit ends its page with fewer messages than `limit`, even though the transcript continues. Use `body["next_page"] is None`.

**`json.loads` can fail on long inputs.** The parameter `tool_use_input_max_bytes` caps tool inputs at 10,000 bytes by default, and `tool_result_max_bytes` has the same default for results. A block cut by either cap is marked `"truncated": true`, and a cut `tool_use` input is no longer valid JSON. Parse untruncated blocks only, or refetch with a higher cap. The value `-1` requests the server maximum of about 1 MiB for each string, while `0` is rejected with 400 Bad Request.

**Missing content goes unnoticed.** A message whose content could not be returned at all, such as one beyond size bounds, has `content_unavailable` set to `true`. The function should report those messages so that the gap is visible.